This shell command asks Anthropic for an organization's daily Claude Code productivity metrics:

```bash
curl "https://api.anthropic.com/v1/organizations/usage_report/claude_code?starting_at=2025-09-08" \
  -H "anthropic-version: 2026-10-21" \
  -H "x-api-key: $ANTHROPIC_ADMIN_KEY"
```

Reading it piece by piece, `starting_at` holds the date, `anthropic-version` states the API version, and `x-api-key` carries a Console Admin API key created by an organization admin. The path `/v1/organizations/usage_report/claude_code` belongs to the Claude Code Analytics API, which is meant for organizations that use the Claude Platform.